Three spelling groups cover the variables in Anthropic's examples of ticket routing with Claude. PHP puts a dollar sign in front of a camel-case name, TypeScript, C#, Go and Java use camel case alone, and Python joins words with an underscore. For the prompt that asks Claude to classify a ticket, this gives `$classificationPrompt`, `classificationPrompt` and `classification_prompt`. For the known label supplied by each test case during evaluation, the same order gives `$actualIntent`, `actualIntent` and `actual_intent`.